A market-research product has thousands of long-running analyst threads spread across older Claude models. The developer wants to move all of them to Claude Fable 5.2 or Claude Mythos 5.2 and was about to write a script that summarizes prior reasoning into plain text.

For the source models below the script is unnecessary, because the existing `thinking` blocks can be replayed as they are. Claude Fable 5.2 and Claude Mythos 5.2 read each other's blocks, plus those from Claude Opus 5.5, Claude Sonnet 5.5, Claude Haiku 5.5, Claude Fable 5.1, Claude Mythos 5.1, Claude Opus 5, Claude Fable 5, Claude Mythos 5 and earlier Opus, Sonnet and Haiku models. This holds on any platform offering both models involved.

Changing the request's `model` field doesn't count as editing the history. With the history intact, the reasoning is kept, and `input_transformations`, which reports dropped blocks, is `[]`.